**Q: I'm new to the Compliance API. How would I see the Claude projects for particular people? Do I pass their email addresses?**

The filter takes user IDs. The List projects endpoint, `GET /v1/compliance/apps/projects`, has an optional `user_ids[]` query parameter, which is an array of strings, so one request can name several users.

To find the IDs, call `GET /v1/compliance/organizations/{org_uuid}/users`, replacing `{org_uuid}` with the UUID of the organization whose users you want to enumerate. Then supply the relevant IDs in `user_ids[]` when you list projects. A user ID looks like `user_xyz456`, the same kind of tagged identifier that appears in the `user.id` field of a returned project.